**Q: Highest `max_tokens` I can put on a non-streaming Messages call before the Anthropic TypeScript SDK blocks it?**

21,333. The SDK runs a long-request check on non-streaming Messages requests: it uses `max_tokens` to estimate how long the call could take. At 21,333 or less, the request passes. Any greater value puts the estimate over 10 minutes, so the SDK throws an `AnthropicError` and sends nothing to the Claude API.

The check is skipped when a `timeout` is set on the client or on the request.

Watch your error handling. `AnthropicError` is the parent class of `APIError`, so a check for `APIError` doesn't match this refusal. To go above 21,333, the recommended route is to stream the response with `client.messages.stream()`.